When a contract is governed by non-US law and its holiday calendar can't be determined, Claude is instructed to flag it: "Governing law is [X] — business-day roll-back uses US federal holidays as a placeholder. Verify against the [jurisdiction] holiday calendar before relying on the effective date." Otherwise the governing law picks the calendar: bank holidays (England & Wales), Feiertage by Bundesland after asking which (Germany), federal and provincial (Canada), public holidays (Singapore), or federal plus any governing state's (US). These rules belong to renewal-tracker, in the commercial-legal plugin of Anthropic's claude-for-legal repository.